Matter workspaces, in the use-case-triage skill of Anthropic's ai-governance-legal plugin (claude-for-legal repository), are controlled by the `## Matter workspaces` entry in the practice-level CLAUDE.md. `Enabled` is `✗` by default for in-house users, and in that state the skill uses practice-level context and the matter machinery stays invisible. If workspaces are enabled and no matter is active, Claude asks which matter the request is for, inviting the user to say `practice-level` or to run:

```
/ai-governance-legal:matter-workspace switch <slug>
```